**Unexpected parameters in `InputResponses`**

An `InputResponses` object carries the client's answers when a Model Context Protocol (MCP) client retries a request in the Multi Round-Trip Requests (MRTR) pattern, which is how servers obtain additional input in specification version 2026-07-28. The object may arrive with additional parameters that the server did not expect. In that case the server SHOULD ignore any information that it does not recognize or does not need.